**Smallest possible Python check that fast mode kicked in on Claude Opus 5.5?**

Send a short message with fast mode requested, then print the `speed` field of the response's `usage` object. With the Anthropic Python SDK on the Claude API:

```python
client = anthropic.Anthropic()

response = client.messages.create(
    model="claude-opus-5-5",
    max_tokens=1024,
    speed="fast",
    messages=[{"role": "user", "content": "Hello"}],
)

print(response.usage.speed)  # "fast" or "standard"
```

The `speed="fast"` argument is what you asked for: fast mode, which offers up to 2.5x higher output tokens per second at premium pricing. The printed value is what happened, either `"fast"` or `"standard"`, depending on the speed the request really ran at. In the raw JSON response, `speed` sits inside `usage` next to `input_tokens` and `output_tokens`.